**Windows policy that should reach the Linux side**

At a hardware vendor, Windows administrator Grace deploys Claude Code policy to every PC. Half the developers actually run Claude Code inside WSL, and she has been copying a second policy file to `/etc/claude-code/managed-settings.json` in each Linux environment.

The key `wslInheritsWindowsSettings` is built for her situation. It makes Claude Code on WSL read the managed settings, the organization's deployed policy, that she rolls out on Windows.

Location decides whether it works. Grace must set it in the HKLM registry or in a file under `C:\Program Files\ClaudeCode`. The Windows managed settings file, `C:\Program Files\ClaudeCode\managed-settings.json`, sits in that folder. The key is managed-only, so a developer who adds it to a user or project settings file sees no effect.